# Troubleshooting: a model change didn't take dynamic workflows out of beta

**Situation.** A developer runs an agent on Claude Managed Agents with dynamic workflows turned on. With this feature, the agent writes a program, called a workflow, that runs many other agents and merges what they return. The developer switches the agent from `claude-sonnet-4-6` to `claude-opus-5-6` and wonders whether the feature is now standard and the beta header can be dropped.

**Cause.** The beta label belongs to the feature. Dynamic workflows are in beta on every model, so no choice of model changes their status. They are delivered through the Managed Agents API, which is listed as beta and as supporting all models. Wide model coverage and beta status are both true at the same time.

**What the header does.** On Claude Platform, a beta header gives a developer access to experimental features and new model capabilities that have not yet become part of the standard API. Dynamic workflows are reached this way.

**Fix.**

1. Keep the beta header, with this exact value:

   ```
   managed-agents-2026-04-01
   ```

2. Don't search for a second header specific to workflows or to the new model. `managed-agents-2026-04-01` is the only beta header listed as required for dynamic workflows.
3. Treat the header and the on/off switch as separate items. The feature is turned on or off with the `workflows` setting in the agent's `multiagent` block; in the C# and Go SDKs these are named `Workflows` and `Multiagent`.
4. Record the feature as beta in the project's notes, whichever model the agent uses.